"Realistic distribution and interaction shape" is a two-part realism check in Claude Platform's eval health checklist. The distribution part compares a handful of the eval's cases with production traffic. The shape part compares the form of the interaction: a single-turn eval will not capture effects that appear only in long multi-turn or agentic settings, and the reverse also holds, so a multi-turn or agentic eval can miss effects specific to single-turn use.